Claude Fable 5.2 has a default effort of `high` on the Claude API, which sets it apart from Claude Opus 5.6 and Claude Sonnet 5.6, both at `medium`. Effort is the parameter that steers adaptive thinking, the mode in which the model decides how much to think. Adaptive thinking is always on for all three models. When a Claude model has no default effort value, it does not support the effort parameter.